**`--repository-folder` for the Claude Code self-hosted runner**

`--repository-folder` is a self-hosted runner flag added in Claude Code 2.1.328. It names the folder that sessions use for a repository at `--capacity 1`, in place of the repository's path under the base folder, which can't be a symbolic link. In the same release, self-hosted runners at `--capacity 1` were changed to refuse a session earlier when the path of a repository it pushes to is a symbolic link.